**Q: How did Anthropic's legal team decide what to automate with Claude first?**

They got into a conference room and whiteboarded their pain points, according to Anthropic's December 2025 article on the team. The lawyers asked what was draining their energy, what felt repetitive and what kept them from doing impactful work. The resulting list was long. It included marketing review turnaround that stretched for days and contract redlining that ate up hours of manual comparison. Privacy impact assessments were on it too, because they followed similar patterns yet required recreating formats from scratch. Even triage of physical mail made the whiteboard.